**Q: I have a multi-page PowerPoint exported as a PDF. How do I ask Claude questions about it from Python?**

Send the PDF as a `document` block through the Claude API. Open the file in binary mode, base64-encode it, and put the document block first in the user message, followed by a `text` block holding your question. Claude processes both the text and the visual elements of the document. With the Anthropic Python SDK:

```python
import base64
from anthropic import Anthropic

client = Anthropic()

with open("./documents/twilio_q4_2023.pdf", "rb") as pdf_file:
    base64_string = base64.b64encode(pdf_file.read()).decode("utf-8")

question = "What was Twilio y/y revenue growth for fiscal year 2023?"
content = [
    {
        "type": "document",
        "source": {"type": "base64", "media_type": "application/pdf", "data": base64_string},
    },
    {"type": "text", "text": question},
]
response = client.messages.create(
    model="claude-sonnet-5-5",
    max_tokens=8192,
    messages=[{"role": "user", "content": content}],
)
print("".join(block.text for block in response.content if block.type == "text"))
```